A failed sign-in to Microsoft 365 from Claude can come from choosing an account type that doesn't match your Microsoft account. The Microsoft 365 connector, which links Claude to services such as Outlook and OneDrive, won't take an organizational account under its personal option or a personal account under its organizational option. Check your choice against the account you actually hold: an Outlook.com, Hotmail, Live, or MSN account needs **Personal account**, and a work or school account needs **Work or school account**.